**"Bundle Credentials are not enabled for this organization." Does that mean the credential I'm trying to delete is stuck in our Claude Tag Bundle forever?**

No, it can still be deleted, but the deletion happens in claude.ai. The full message from the Claude Tag API (beta, available only to Claude Enterprise organizations) names the way out:

```text
Bundle Credentials are not enabled for this organization; an organization owner can delete the credential in claude.ai
```

It arrives with status `403` and the code `claude_tag_credentials_not_enabled`. The cause is that your organization can't use the API's credential endpoints, so your delete request was refused. Tell an organization owner which credential should go, and ask them to delete it in claude.ai.